Safety Cases in Enterprise Frontier Safeguards (EFS, in beta) appear in a customer-owned bucket as files such as `<organization ID>/review-cases/<id>.json`, and your team answers one by creating a response file such as `<organization ID>/review-responses/<case_id>.json`. They also set a precondition for storage changes. Respond to a workspace's open Safety Cases, and wait until they close, before you change or remove that workspace's bucket. If the bucket change happens first, Anthropic might not read your response file.